Before recommending a departure time, a sailing app's trip advisor fetches the wind forecast, tide table, sunset time, marina availability and fuel dock hours. On the Claude API that means five roundtrips: Claude emits a `tool_use` block, the result comes back as a `tool_result` block, and the cycle repeats for the next lookup.

Programmatic tool calling on Claude Platform collapses such a sequence. Claude writes a single code block that calls all five functions, and Anthropic's code execution sandbox runs it. One script takes the place of the five separate `tool_use` and `tool_result` exchanges.

The approach fits chains of tool calls that can run as a single script, as these lookups can. It also spares the context window, because the intermediate results from calls made within the sandbox never enter the conversation history.